A host machine with Python 3.10+ but no git can still be used to set up an M5Stack Cardputer-Adv from Claude Code. Python at version 3.10 or later is required, whereas git is not: when it is missing, `/maker-setup` switches to a curl+tar download instead of a clone. These are the host prerequisites of Anthropic's cwc-makers plugin for the Code-with-Claude Makers kit.